Product settings at a router company change with each firmware release, so its support bot must consult the knowledge base on every question. The developer currently relies on a prompt line saying "always look it up first" and wants something firmer.

The Claude Messages API offers `tool_choice`, a request parameter that can force a call to a named tool. Forcing the search tool guarantees that the retrieval step of a RAG (Retrieval-Augmented Generation) flow runs each time. With the Python SDK and `claude-opus-5`:

```python
knowledge_base_tool = {
    "name": "search_knowledge_base",
    "description": "Search the company knowledge base for information",
    "input_schema": {
        "type": "object",
        "properties": {"query": {"type": "string"}},
        "required": ["query"],
    },
}

response = client.messages.create(
    model="claude-opus-5",
    max_tokens=1024,
    tools=[knowledge_base_tool],
    tool_choice={
        "type": "tool",
        "name": "search_knowledge_base",
        "disable_parallel_tool_use": True,
    },
    messages=[{"role": "user", "content": "How do I change the timeout?"}],
)
```

The tool then returns `search_result` blocks with citations enabled, which Claude cites in its answer.